Software from Anthropic may contain open source components, which raises the question of how their license terms relate to Anthropic's own agreement with consumers. Anthropic addressed both the possible inclusion and that interaction in changes that became effective on April 15, 2024. A user looking for the details should read the updated Consumer Terms of Service, where the change summarized as "Open Source" was made.